In a design studio's task list, the status column reads "done," "Done!" and "finished," deadlines are typed five different ways, and owners appear as initials nobody can decode.

Claude Sheets, the beta spreadsheet built into Claude on Pro, Max, Ultra, Team, and Enterprise plans, has cell types for this. The project manager right-clicks a cell, selects "Insert," and then selects "Dropdown," "Checkbox," or "Date." Double-clicking a date opens a date picker to change it, unless a formula calculates that date.

For owners, the studio's plan matters. On Team and Enterprise plans, typing @ in a cell lets her select a person from the organization. A cell can hold several people, so for a task shared by two designers she clicks the cell to add more.